Ten identical-prefix requests fired at the Claude API at the same moment get no discount from prompt caching; all ten are charged full price. Each arrives while the shared prefix is still being written to the cache, and an unfinished entry cannot be read. Reads become possible once the first response starts streaming. This rule about when entries become available is the concurrent-request timing constraint of Claude prompt caching.